The spreadsheet-formula helper inside an accounting product has an automated test suite for its Claude API outputs. The same repository holds an agent loop that drafts month-end commentary, which no test touches. The team proposes lowering effort in both places and citing the passing suite as proof.

The suite supports only half of that plan. An eval validates just the traffic class, or distinct workload, that it covers. Effort is a tradeoff lever, like budgets, model choice and multi-model architectures: it exchanges cost for intelligence. On the formula helper it can be tested against the suite. On the commentary loop it is marked "needs an eval before applying", the same treatment as in a project with no eval at all. Free wins such as prompt caching or output-token hygiene remain safe to propose for the uncovered loop.